**When did the Anthropic Java SDK get the global endpoint for Vertex? Our pinned version is 2.1.0.**

You are one release short. Support for the Vertex global region endpoint was added in anthropic-sdk-java 2.2.0, released on 2025-07-18, while 2.1.0 dates from 2025-06-11.

Moving to 2.2.0 brings three more features from that release. The API types gained support for Search Result Content Blocks. The client gained a `withOptions` method. Per-endpoint base URL support was also implemented in the client. Other Vertex endpoints came later: the US multi-region endpoint in 2.21.0 (2026-04-07) and the EU region in 2.24.0 (2026-04-09).